Drifting away from upstream is the expected outcome, not a problem, for a team that forks Anthropic's incident-response kit for Claude. Once forked, the code belongs to that team, and it is expected to change as the team adds to its playbooks. This follows from the status the README assigns to the On-Call Kit, which is published on GitHub at anthropics/oncall-kit as reference code.